**Q: What do the AWS-specific steps look like when Claude Code GitHub Actions runs on Amazon Bedrock? And do I have to set the region twice?**

Once is enough. The `aws-actions/configure-aws-credentials@v4` step assumes the IAM role whose ARN is stored in the `AWS_ROLE_TO_ASSUME` secret, and it exports your `aws-region` value as `AWS_REGION` for the rest of the job. Replace `us-west-2` with your own region. The action step then selects Bedrock with `use_bedrock: "true"` and names the model in `claude_args`:

```yaml
- name: Configure AWS Credentials (OIDC)
  uses: aws-actions/configure-aws-credentials@v4
  with:
    role-to-assume: ${{ secrets.AWS_ROLE_TO_ASSUME }}
    aws-region: us-west-2

- uses: anthropics/claude-code-action@v1
  with:
    github_token: ${{ steps.app-token.outputs.token }}
    use_bedrock: "true"
    claude_args: '--model us.anthropic.claude-sonnet-4-6'
```

The `github_token` value here comes from an earlier step, `app-token`, that generates a custom GitHub App token. The workflow also needs the `id-token: write` permission.